**Q: How do I get an agent to kick off a Resend automation for one person, and then check what happened?**

With the Resend connector in the Claude marketplace, the agent sends an event. Events are what trigger automations for a contact, and the connector can send them. It can also create, update and remove the event definitions. To check the result, the connector can review the runs of an automation, and its tools include `get-automation-runs`. The automations themselves are manageable through the same connector, which can create, list, get, update and remove them, with tools such as `create-automation` and `get-automation`.